Two requests reach Lakshmi, who administers Claude Cowork at a consulting firm. Consultants are tired of re-explaining an engagement's background at the start of every session. Analysts say that their work begins in one application and finishes in another, and they carry it across by hand.

Each request maps to a capability that Anthropic advises evaluating as a governance decision, not just a feature toggle. Memory enables Claude Cowork to retain context across sessions, which addresses the consultants' complaint. The question to evaluate is what level of persistent context fits the organization's data policies.

Office agents, also called Claude across apps, lets Claude work across applications. Here the question is whether teams' workflows cross application boundaries. The analysts' work does, which counts in its favor. Lakshmi weighs each capability against its own test as the rollout scales.